**Champion Kit and sending messages**

The Champion Kit plugin's instructions say never to send a message to anyone. Notes and invites it produces in Claude Code are drafts for the user to edit and send. There is one exception, the office hours calendar event. That event is created only with the user's own calendar connector, only after the user approves the exact event, and only with the people the user names.